Strings in the `packages` field of a Claude Managed Agents (beta) cloud environment can pin a version, and the notation follows the package manager. `pip` takes a double equals sign, as in `"sqlalchemy==2.0.30"`. `gem` takes a colon, as in `"rails:7.1.0"`. Both `npm` and `cargo` take an at sign, as in `"express@4.18.0"` and `"hyperfine@1.18.0"`. A `go` entry is a module path like `"golang.org/x/tools/cmd/goimports@latest"`, and `apt` entries such as `"graphviz"` are system packages installed with apt-get.